**`app.updateModelContext` in MCP app widgets**

`app.updateModelContext({ content })`, a method on the `App` object from `@modelcontextprotocol/ext-apps`, updates Claude's context silently. No message becomes visible in the chat, which sets it apart from `app.sendMessage`, the method that posts a visible conversation turn. Anthropic's `build-mcp-app` skill recommends it for state in an MCP app widget that informs Claude but doesn't warrant a chat bubble, such as what the user is currently viewing.

```js
app.updateModelContext({
  content: [{ type: "text", text: "Currently viewing: orders from last 30 days" }],
});
```